# Code Review: A Grading Prompt That Asks Too Little

A teammate evaluating prompts for Claude on Google Cloud's Vertex AI submitted this Python grading prompt for a model grader, meaning an AI model that scores another output. The review applies the guidance in Claude Academy's Vertex AI course.

```python
eval_prompt = f"""
Rate this from 1 to 10: {output}
"""
```

**Comment 1: three of the four ingredients are missing.** A grading prompt should be comprehensive. It needs a clear role definition for the grader (for example, "You are an expert code reviewer"), the original task, the AI-generated solution, and specific output format requirements. This draft supplies the solution and a score range, but no role, no task and no specified structure for the reply.

**Comment 2: a bare score is not enough.** Ask for strengths, weaknesses and reasoning together with the number. The course recommends this because it keeps the grading model from defaulting to middling scores like 6 and forces a more thoughtful evaluation.

**Comment 3: carry the reasoning into the results.** Once `grade_by_model` returns a parsed evaluation with those fields, the test case runner should keep both the score and the explanation:

```python
def run_test_case(test_case):
    output = run_prompt(test_case)

    # Call the model grader
    model_grade = grade_by_model(test_case, output)
    score = model_grade["score"]
    reasoning = model_grade["reasoning"]

    return {
        "output": output,
        "test_case": test_case,
        "score": score,
        "reasoning": reasoning
    }
```

In this runner, `run_prompt` produces the output under test, and `grade_by_model` sends the grading prompt. The returned dictionary holds four keys, so each score stays beside the test case, the output and the grader's stated reasoning.